**Q: Halfway through a Claude Science conversation, Claude changed to a different model. Another time it paused. Is that a glitch?**

It may be that a message was flagged. In Claude Science (beta), a flagged message can lead Claude to switch models or pause during the conversation. The Claude Help Center describes which kinds of requests can be flagged and what happens afterward, with one article per model family, each titled "Why Claude switched models in your conversation with" that family's models:

* Opus models: support.claude.com/en/articles/16049681
* Sonnet models: support.claude.com/en/articles/17161993
* Fable models: support.claude.com/en/articles/15363606

Read the one for the model family you were using.